A course creator needs a 40-second video of one AI host reading a welcome message. Each generated clip lasts 15 seconds at most, and he worries that the host will sound like a different person after every cut.

The UGC video pipeline in the QuickDesign skill (anthropics/claude-plugins-community repository) is built around this problem. It makes the video from several calls to Seedance 2.0 R2V, the reference-to-video model, with one call per segment of the script. Segment 1 is generated first, with native audio. Its audio is then extracted and always passed as `--reference-audio` to every later segment, which is how the pipeline enforces voice continuity. Segments 2, 3 and onward all point back to the first segment's audio. When every segment is rendered, they are concatenated into the final video with ffmpeg using `-c copy`.